**Q: What happens in the MCP Go weather example if someone passes a lowercase state like "ca", or an alert arrives with blank fields?**

Both cases are handled. The `get_alerts` tool in the Model Context Protocol (MCP) tutorial's Go server uppercases the two-letter US state code with `strings.ToUpper(input.State)`, then requests `https://api.weather.gov/alerts/active/area/{state}` from the National Weather Service API, so "ca" becomes "CA".

Each alert is formatted with its event, area, severity, description and instructions. For empty fields, `cmp.Or` supplies a fallback:

```go
props := alert.Properties
event := cmp.Or(props.Event, "Unknown")
areaDesc := cmp.Or(props.AreaDesc, "Unknown")
severity := cmp.Or(props.Severity, "Unknown")
description := cmp.Or(props.Description, "No description available")
instruction := cmp.Or(props.Instruction, "No specific instructions provided")
```

A blank severity therefore prints as "Unknown", and a blank description prints as "No description available".